# Cutover timeline: moving a live workspace onto Enterprise Frontier Safeguards

This schedule is for a company that offers Enterprise Frontier Safeguards (EFS) to its customers on Claude Platform and wants to enable it, through the Claude Console, in a workspace that is already serving requests.

**Well ahead: confirm that the workspace qualifies.** The Default Workspace is excluded. So is any workspace on Legacy zero data retention (Legacy ZDR), which has to be replaced by a newly created workspace. A workspace linked to one customer has its own rules for linked workspaces. Every other existing workspace can take EFS.

**Before the switch: prepare the traffic.** Get the user profiles of the workspace's customers approved and send their IDs. Relocate any other traffic. Requests without an approved ID can be refused by Anthropic as soon as EFS is on.

**The switch.** On the workspace's **Data retention** page, select **Enterprise Frontier Safeguards**, choose your bucket for both storage settings, choose your key if you use one, and save.

**The next 2 hours.** Turning on EFS also turns on Access Transparency, the Compliance API record of access to your data by Anthropic personnel. Recording begins up to 2 hours later, and access during that period might leave no record. A brand-new workspace has the same delay: one created with EFS on has Access Transparency on before its first request, yet recording can still begin up to 2 hours afterward.

**Long afterward.** In a workspace that was already carrying traffic, requests sent shortly after Access Transparency turned on can remain uncovered for as long as they're kept. To avoid that lasting gap, move the traffic to a new workspace.